Two lookups go out in one turn, two answers come back, and a logistics developer needs Claude to know which answer belongs to which request. She was about to label the outputs with a counter of her own.

The Claude API supplies the link. Each `tool_use` block in a Claude response has a `name`, an `input` such as `{'location': 'London'}`, and its own `id` such as `toolu_016w2JwNyoLzMzEVbLpH62xJ`. Parallel calls carry different IDs: in the Claude Cookbook run on Claude Sonnet 5.5, that ID belonged to the `weather` call, while the `news` call in the same turn had `toolu_01VbrLTn6hoqbSCzFdsJSTYm`. Each `tool_result` block, which returns a tool's output, points to its call by copying the ID into `tool_use_id`. In the Anthropic Python SDK, with `tool_result` holding her function's return value:

```python
tool_results.append(
    {
        "type": "tool_result",
        "tool_use_id": tool_use_block.id,
        "content": json.dumps(tool_result),
    }
)
```